Literature Benchmarking, Phase 8 of the Optimization Function Selection reference in the scientific-problem-selection skill of Anthropic's bio-research plugin, gives Claude three questions to put to the user when benchmarking impact with PubMed. What papers should be analyzed as benchmarks? What search terms capture the field's impact exemplars, meaning the papers the user considers high-impact? Are there specific journals or authors whose framing to emulate?